Someone about to use Claude in Amazon Bedrock for the first time should send their AWS admin four questions. Which AWS account should I use? What is my role called? At which web address, known as the start URL, do I sign in? Which AWS Region hosts the sign-in service? With those answers the user can sign in from a terminal with the AWS CLI. The sign-in service in question is IAM Identity Center.